**Starting a session from the terminal: the agent field is an object with a type, ID and version. How does that go on a command line?**

Pass it as one flag value. The `ant` CLI maps scalar request fields straight to flags, and a structured field takes either strict JSON or a relaxed YAML-like syntax in which keys are unquoted and quotes around strings are optional. Here `--agent` is structured, while `--environment-id` and `--title` are scalars:

```bash
ant beta:sessions create \
  --agent '{type: agent, id: agent_011CYm1BLqPXpQRk5khsSXrs, version: 1}' \
  --environment-id env_01595EKxaaTTGwwY3kyXdtbs \
  --title "CLI docs test session"
```

The strict form, `'{"type": "agent", "id": "agent_011CYm1BLqPXpQRk5khsSXrs", "version": 1}'`, is accepted too. Sessions are in beta, so the command uses the `beta:` prefix, which sends the `anthropic-beta` header automatically.